When an in-person meeting has no room or a remote one lacks a video link, you don't have to edit the event yourself. Look over the list of gaps Claude found, then tell it to go ahead, adding any preference such as the floor where you'd like the room to be. The booking and the link are applied straight to the calendar event by the Claude in Chrome extension.